Tomasz, a developer at an apparel brand, is connecting an in-house returns app to the company's back-office system. His requests keep failing, and he isn't sure which fields a record expects or how the call should be formed.

The back-office system is Fulfil, an ERP for e-commerce brands, and the Fulfil connector gives Claude the reference material for this job. Claude gets model schemas, which describe the structure of Fulfil's record types, along with API docs for both REST and JSON-RPC. With these, Claude can help write and debug integrations against the merchant's own Fulfil instance. The connector's tools include `list_models`, `get_model_schema`, `get_model_rest_api_docs` and `get_model_jsonrpc_api_docs`. Tomasz can show Claude the failing request and ask for help debugging it with the schema and docs for the record type involved.